**A pairing session: getting the imports right for a Managed Agents agent in Rust**

Two engineers were writing their first agent definition for Managed Agents (beta) with the Anthropic Rust SDK.

**Priya:** I can't tell where the types live. Should I try a few names until one compiles?

**Tomas:** Follow the method instead. A call such as `client.beta().vaults()` takes its types from `anthropic::types::beta::vaults`. The resource name in the method is the module name. For exact type names, open the crate's `api.md` or its Rust code.

**Priya:** So `client.beta().agents()` pairs with `anthropic::types::beta::agents`.

**Tomas:** Yes. For an agent with the built-in toolset, these six come from that module:

```rust
use anthropic::types::beta::agents::{
    AgentCreateParams, BetaManagedAgentsAgentToolset20260401Params,
    BetaManagedAgentsAgentToolsetDefaultConfigParams, BetaManagedAgentsPermissionPolicy,
    BetaManagedAgentsWebFetchToolConfigParams, BetaManagedAgentsWebSearchToolConfigParams,
};
```

**Priya:** For the environment I wrote `EnvironmentCreateParams::new("my-dev-env")`, with the name as the argument. I assumed that the agent worked the same way.

**Tomas:** It doesn't. The agent's params go through a builder. Name and model come first, then `.build()`, and the system prompt is chained on afterwards:

```rust
let params = AgentCreateParams::builder()
    .name("Coding Assistant")
    .model("claude-opus-5-6")
    .build()
    .system("You are a helpful coding assistant.");
```

**Priya:** And the tools?

**Tomas:** They follow `.build()` too. Once you have a toolset value, add `.add_tool(toolset)` to that chain.

**Priya:** One more thing. Half of these names start with `Beta`. Where do I configure the beta header on the client?

**Tomas:** Nowhere. The Managed Agents methods that you reach through `client.beta()` send it for you.